`role_ids`, the attribute of the Anthropic Terraform provider's `anthropic_beta_rbac_group` resource that lists the RBAC (role-based access control) Role IDs attached to a group, can come back as `null`. That value means role data was temporarily unavailable. It should not be read as an empty list of roles; a retry is needed to tell the two cases apart.